**How design variants reach a trade study**

When the `design-space-explore` skill in the claude-for-manufacturing plugin finishes, its output has to arrive at the `trade-study-report` skill in an agreed shape. No numbered chain covers these two skills, but they relate as producer and consumer just as `breakdown-diagnosis` and `daily-production-report` do in Chain 4. The document that fixes the agreed shape is the variant manifest contract, at contract version 4, which Anthropic keeps in the anthropics/claude-plugins-official repository on GitHub.